**Customer-owned storage: providers and the required test**

Customer-owned storage for the Enterprise Frontier Safeguards beta on Claude Platform is a bucket in either Amazon S3 or Google Cloud Storage, and each provider has its own setup steps. Whichever you use, the bucket is available to workspaces only after **Test setup** passes. If it can't be selected while you create a workspace, confirm that result first. Your Anthropic account team is the next contact when the check doesn't help, or when the Claude Console fails to finish creating the workspace.